**Having Claude call out the prospect gap**

Gift counts and prospect requirements alone leave a fundraiser to work out which tiers of a campaign are short of qualified prospects. Claude, in the Claude app, can perform that comparison itself, measuring the requirements in its gift pyramid (the tiered chart of needed donations) against a typical pipeline and pointing out where the gap lies. The user gets this by including an instruction such as "flag where I'm thin" in the prompt.